Running an export of Managed Agents session files a second time into the same folder overwrites the earlier copies when the Java code passes `StandardCopyOption.REPLACE_EXISTING`. Each copy is named after its file ID, so the same file lands on the same path. The full statement is `Files.copy(download.body(), outDir.resolve(entry.id()), StandardCopyOption.REPLACE_EXISTING)`, where `outDir` is the folder and `entry` is an item in the session's beta file list. The `download` variable is opened in try-with-resources from the Anthropic Java SDK call `client.files().download(entry.id())`.